**I'm writing a new automation script around Claude Code. Should I use plain `-p` or add `--bare`?**

Add `--bare` unless the run needs hooks. Bare mode is the recommended choice for scripted and SDK calls that work without them. It starts faster because Claude Code skips auto-discovery of hooks, skills, custom commands, subagents, MCP servers, auto memory, and CLAUDE.md.

There is also a forward-looking reason: `--bare` will become the default for `-p`, the non-interactive flag, in a future release. For now you pass it yourself:

```bash
claude --bare -p "Summarize README.md" --allowedTools "Read"
```

The exception matters. Hooks don't run in bare mode, and neither do Agent SDK hook callbacks, so a run that relies on them should not use it. Bare mode also ignores your subscription login, so set `ANTHROPIC_API_KEY` for this command.